**Porting a helper agent to TypeScript**

Hamid is moving a colleague's Python script to his team's TypeScript codebase. The script uses the Claude Agent SDK and wraps a code-review helper in an `AgentDefinition(...)` call. He needs to know what the equivalent looks like on his side.

The helper is a subagent, a separate agent instance that the main agent spawns for a focused subtask. In the TypeScript SDK, Hamid imports `query` from `@anthropic-ai/claude-agent-sdk` and writes each subagent as a plain object, keyed by its name, under `options.agents`:

```typescript
import { query } from "@anthropic-ai/claude-agent-sdk";

for await (const message of query({
  prompt: "Review the authentication module for security issues",
  options: {
    allowedTools: ["Read", "Grep", "Glob", "Agent"],
    agents: {
      "code-reviewer": {
        description: "Expert code review specialist. Use for security reviews.",
        prompt: "You are a code review specialist.",
        tools: ["Read", "Grep", "Glob"],
        model: "sonnet"
      }
    }
  }
})) {
  if ("result" in message) console.log(message.result);
}
```

The fields `description`, `prompt`, `tools` and `model` carry over under the same names.